**Why the Claude button on a connector's login page is required**

The Claude button on a connector's login page gives returning users a way back into their account. Signing in with Claude, in beta for remote MCP connectors with a Verified listing, lets people sign up for a product with their Claude account instead of creating a separate login. Those people have no password with the product. When they come back to the authorization server's login page, they need this button, so it is required and not optional.